**Q: My Claude chat app now summarizes history when it gets long, and it works in testing. What should I change before real users see it?**

For manual compaction, where your code replaces the message history with a summary, the Claude Cookbook (November 2025) suggests several production changes.

Tailor the summary prompt to the conversation type, whether brainstorming, technical support or tutoring. Check too that the prompt captures the domain-specific information your users care about, because the summary is all that later turns build on.

Tell users what is happening. The summary is a separate API call, so display a message such as "Summarizing conversation..." to explain the pause.

Raise the threshold as well if you kept the Python example's `COMPACTION_THRESHOLD = 3000`, which is low for demo purposes.